**Self-check: predict what happens to the scripts**

Each problem is set on the primary thread of a Claude Managed Agents session with async tools (beta, header `managed-agents-2026-04-01`), where the agent's scripts make its tool calls. "Exhausted" describes a `session.error` event whose `retry_status` has the type `exhausted`. A stop cuts a turn short but usually leaves scripts open.

**Problems**

1. A script is working when an `exhausted` error reports that the thread isn't allowed to use its model.
2. The turn stops at `compaction_limit_reached_error`, and you send a message while a script works.
3. The turn stops at an `exhausted` error from outside a model request, one that fits no other stop and doesn't end scripts outright. The thread wasn't restarting. You send a message before it goes idle.
4. The thread is at `requires_action`. You send a message without answering the waiting call, and the error from problem 3 comes as the server starts to run the thread again.

**Answers**

1. This error doesn't count as a stop. The server ends the scripts and closes their calls, as it does when the thread isn't allowed to run.
2. The script stays open, and the agent can read the message before the script ends.
3. The message ends the scripts, except one that waits only on you. No other kind of stop on the primary thread gives a message this effect.
4. The rule from answer 3 doesn't apply. The thread goes idle with `requires_action` a second time and the scripts stay open. Your message isn't read until the thread gets its next input, and an answer to another call would have been held in the same way.